**Q: Any numbers on employees actually using an internal AI agent at a financial company?**

Anthropic reported figures for Block in its October 30, 2025 article "Building AI agents for financial services." Block's internal AI agent reached 4,000 active users out of 10,000 employees. Those users spanned 15 different job profiles, in sales, design, product, customer success, and operations.

The article also described the pace of growth. Adoption doubled in one month, and user engagement increased 40-50% weekly as employees found new ways to use the agent. Anthropic offered Block as an example alongside its advice to present agents to staff as enhancement rather than replacement.